Kwame, a data analyst at a logistics firm, pastes delivery notes into a chat window every morning and copies the replies into a spreadsheet by hand. He would rather have a program do it, but he has never called a language model from code.

The opening module of the Claude Academy course "Building with the Claude API" is where he should begin. It is called "Accessing Claude with the API". After an introductory lesson, "Accessing the API", it teaches getting an API key and making a request, the first steps for his program. Lessons follow on multi-turn conversations, system prompts, temperature and response streaming. The last lesson, "Structured data", is the closest match to his aim of getting replies into spreadsheet columns. The module closes with "Quiz on accessing Claude with the API".